**Q: The Claude Opus 5.5 system card has a Terminal-Bench number. Same test as the Terminal-Bench 3 scores Anthropic measured on Claude Managed Agents, I assume?**

No, they are different measurements and cannot be compared. The system card reports Terminal-Bench 4.0, run in Claude Code at `max` effort. The Claude Managed Agents runs of August 2026 used Terminal-Bench version 3.0, and their scores are not comparable with the public Terminal-Bench leaderboard either.

Each Terminal-Bench 3 score is a raw pass rate: the share of a model's 148 attempts that passed, which comes from running all 74 tasks two times. Expect noise as well, because an individual run swings by 5 to 11 points.